Lucía maintains an agent that enters purchase orders into a wholesaler's desktop software. Each order needs a click, some typing, another click, and more typing, and in her setup every one of those steps has waited on a separate call to the model. She wants orders to finish sooner.

The updated computer use tool, released when computer use became generally available on the Claude Platform, changes that pattern. Computer use lets an agent work from a screenshot, clicking, typing, and scrolling as someone at the keyboard would. The updated tool lets Claude take several actions per turn instead of one per model call. Anthropic says tasks therefore finish in fewer calls and less time. The new browser use tool, for agents that work in web applications, uses the same multi-action turns.